**Q: Presumably I put someone into a Claude Enterprise group by updating their user record with a group field?**

Membership is handled from the group's side instead. The Admin API treats group members as their own resource, nested under the group:

```text
GET    /v1/organizations/rbac_groups/{rbac_group_id}/members
POST   /v1/organizations/rbac_groups/{rbac_group_id}/members
DELETE /v1/organizations/rbac_groups/{rbac_group_id}/members/{user_id}
```

The `POST` adds a person to the group, the `DELETE` takes the person identified by `user_id` out of it, and the `GET` reads who is currently in it. The call on the user record, `POST /v1/organizations/users/{user_id}`, is for changing a member's organization role.

Use an Enterprise Admin API key for your Claude Enterprise (claude.ai) organization: group `GET` requests need `read:rbac_groups`, and group `POST` and `DELETE` requests need `write:rbac_groups`.